The stage at which an MCP connector breaks determines which error Claude displays on claude.ai or in the desktop app. When the initial handshake with the server never finishes, the text is "Couldn't reach the MCP server." An OAuth flow that begins but stalls before completion, or a server URL that redirects to another host, produces "Authorization with the MCP server failed." If the connection is already established and a call to one of the server's tools goes wrong, Claude reports "Unexpected error while invoking tool."